**Must I always make two API calls, one to create and one to send, before a Claude Managed Agents session does anything?**

No, a single call can cover both. Claude Managed Agents (beta) accepts a session's first task in either of two ways. You can create the session and then send it a user event, or you can place that first event in `initial_events` on the create request. That array is processed in order, supports `user.message` and `user.define_outcome` events, and holds at most 50. When it is non-empty, the session is created directly in the `running` status with no further request.

Both routes deliver an event, and events are what drive execution. The session is a state machine that tracks progress, so creating one without any event starts no work.